Marisol, operations director at a freight company, has just signed a Claude Enterprise contract. Dispatchers, developers and office staff are all asking where they can start using Claude, and she wants to know what she has to offer them.

Claude Enterprise calls each place where members use Claude a surface. One contract can include several surfaces, such as Claude chat, Claude Cowork, Claude Code and Claude for Microsoft 365. Under most Claude Enterprise contracts, every surface that the contract covers is available for the organization to switch on.

Marisol's first step is to check which surfaces her contract includes, since that list is what she can turn on. Being available does not mean being in use: each surface has an on/off switch for the whole organization, and who can use a surface once it is on depends on each member's role.